Analysts at a marketing firm ask an agent, built on the Claude API, to repair broken data pipelines. Their messages are short: "yesterday's signup numbers are missing from the dashboard." The engineer writing eval cases is unsure how much background each test prompt should carry.

For agentic cases that ask for a diagnosis or a fix, the guideline is "symptom, not investigation." The prompt holds what a user would plausibly report, and the agent fetches the rest itself.

So the test prompt is the analyst's complaint about missing signup numbers, worded as an analyst would word it. The job logs and pipeline files stay in the environment for the agent to find. If the prompt already named the file or quoted the log line, the eval would measure whether the model can read a hint, not find one.